The organization admin view in Claude for Government is where a single organization, a workspace within the agency's tenant, is administered. A tenant administrator opens it by clicking the organization's name in the list on the Organizations page. While in that view, the tenant administrator is acting as an Owner of the organization and can manage its users, its seats and its settings.